**Worked Example: One Email Campaign with the ActiveCampaign Plugin for Claude**

Consider a marketer at a bookshop who uses ActiveCampaign and has added the ActiveCampaign plugin to Claude. She is preparing an email announcing new arrivals. Her requests show which part of the plugin matches each stage.

**Drafting.** She wants to copy a past send and rewrite it for the new titles. That is work for `campaign-strategist`, which plans, generates, edits and troubleshoots email campaigns. Creating or drafting a campaign from nothing, planning email content and choosing audiences are also among its uses.

**Follow-up.** Next she wants a drip sequence, a series of emails sent over time, along with a trigger to start it. `automation-builder` covers this, since it designs, troubleshoots and optimizes marketing automations. It would also apply if she later needed to debug why the automation wasn't working.

**Delivery trouble.** After the send, she mentions that some messages went to spam. `deliverability-advisor` diagnoses and fixes email deliverability issues, and spam placement is one of the situations it is meant for. The others are high bounce rates, domain authentication (SPF/DKIM/DMARC) and sender reputation problems.

**Results.** To see how the email performed, she runs a slash command:

```
/campaign-report
```

It generates a performance report for recent email campaigns, containing metrics, trends and recommendations. For a wider view, `/weekly-digest` produces a weekly marketing digest that summarizes activity across campaigns, automations, contacts and deals.